Create Plugin Version, in the Claude Plugins API for Claude Enterprise organizations, takes a `multipart/form-data` body in the same format used for creating a Plugin. The version's files can be sent in two ways. One is a part per file, where each part's filename is that file's path within the Plugin, for example `skills/review-pr/SKILL.md`:

```bash
-F 'files[]=@SKILL.md;filename=skills/review-pr/SKILL.md'
```

The other is a single `.zip` or `.plugin` archive that holds all of the files.